**Q: My test Covered Model request in our "Eligible customers" workspace came back with a 404. Should I flip that workspace to 30-day retention in the Claude Console to get past it?**

No. If you get a 404 or 400 error in your "Eligible customers" workspace, don't turn on 30-day retention to clear it. In the Legacy ZDR setup, that workspace carries requests for customers you confirmed are eligible for zero data retention (ZDR), and it is the one that should not have 30-day retention. The 30-day setting belongs on your "All other customers" workspace. Leave the retention setting as it is, and take questions about the setup to your Anthropic account team.